Before wiring up the screens of a conference-room panel, Devon needs to know which values come back after the panel asks Zoom to start a sign-in. Zoom's `/oauth/devicecode` endpoint, the first step of the Device Authorization Flow, returns five fields: `device_code`, `user_code`, `verification_uri`, `expires_in` and `interval`. The Zoom plugin's OAuth flows guide in anthropics/knowledge-work-plugins gives this sample response:

```javascript
{
  device_code: "GmRhmhcxhwAzkoEqiMEg_DnyEysNmsh6JCl-fNkAghaUg",
  user_code: "ABC-DEF",
  verification_uri: "https://zoom.us/activate",
  expires_in: 900, // 15 minutes
  interval: 5 // Poll every 5 seconds
}
```

The panel shows `user_code` and `verification_uri` to the person signing in and sends `device_code` when it polls for a token. In the sample, `expires_in` of 900 seconds means the code lasts 15 minutes, and `interval` tells the panel to poll every 5 seconds.